A Ruby or PHP developer gets the same three areas of Claude API guidance as a Python developer: the beta tool runner, beta Managed Agents, and the Messages API SDK. That holds for TypeScript, C#, Go and Java too. cURL differs in one respect, as the tool runner doesn't apply to it, which leaves the Messages API and beta Managed Agents. This coverage comes from the `claude-api` Agent Skill.